A bakery owner wants a say in every wording change to her Claude-powered ordering assistant, and her developer wants to know if the automated improvement loop ever edits the code that runs the tests.

Eval hill-climbing (change the app, re-run a fixed eval, repeat) has an approval mechanism for each concern. With `approve_each_round` set, every round shows its diff and a one-line rationale and waits for a yes before running. A no counts as a reverted round, and her reason is recorded in `change.md`. The second mechanism depends on what the patch touches: if it changes any path listed in `_state.json.harness_paths`, the next run stops for `--approve-harness`. The developer is shown the diff and must give an OK, so that round cannot run unattended.